An online shop is expanding abroad, and Luis has to make its checkout handle more than one currency. The work will spread over many files, and he wants to see the approach and discuss it with a colleague before a single line changes.

In Claude Code, he can ask for a plan and say in the same prompt that editing must wait. The Claude Code prompt library's example for planning a multi-file change before touching code reads:

```text
plan how to refactor the payment module to support multiple currencies. list the files you would change, but don't edit anything yet
```

The first sentence names the goal and asks for a plan. The second, `list the files you would change, but don't edit anything yet`, asks for the file list and tells Claude to hold off on edits. Luis can attach that same instruction to a plan request for any other module.